Custom widgets in Claude for iOS are widgets that Claude builds on request and that a user then adds to the Home Screen of an iPhone or iPad. To make one, ask in a chat, for example "Make me a water tracker widget," or start from a template in Settings > Widgets in the Claude app. The feature is in beta on the Pro, Max, and Ultra plans, and a widget can't be made in an incognito chat. These custom widgets are separate from the Claude widget that starts a new chat, dictation, or a photo.